**How a refusal surfaces in a Claude Managed Agents session**

On the Messages API, a refusal is a 200 response with `stop_reason: "refusal"`, produced when a safety classifier declines a request. Claude Managed Agents reports the same outcome through session events. When a refusal happens, the turn in progress ends and the session goes idle. The event that carries the news is `session.status_idle`, so the handler for that event is the place to look for a refusal.

Two fields on the event can signal the refusal: `stop_reason.type` and `stop_details.type`. A turn counts as refused when either of them holds the value `refusal`. They don't always appear together, and either one can be the only sign. An application that reads only `stop_reason.type` will miss the turns where `stop_details.type` alone says `refusal`, and an application that reads only `stop_details.type` has the opposite blind spot.

This differs from the rule for a plain Messages API response, where checking `stop_reason` is the way to detect a refusal. Developers who move from Messages to Managed Agents need to widen the check to two fields, and to read the nested `type` of each.

The API reference lists the exact shapes under `beta/sessions/events`. There are two of them: `beta_managed_agents_session_refusal` and `beta_managed_agents_session_refusal_stop_details`. Those are the names to search for when you need the field definitions for a session refusal.